**Viewing a Claude Code session's plan in the sidebar or an editor**

To look at the plan Claude wrote for your session, pass `open` to the `/plan` command while in a local terminal session of Claude Code. The plan appears in one of two places, the sidebar or your editor. If you notice that plan mode switched on after the plan opened in your editor, that is expected: `/plan open` enables plan mode whenever it uses the editor.